**From raw data to projected revenue in the dcf-model skill**

The dcf-model skill, part of the model-builder plugin in Anthropic's financial-services GitHub repository, instructs Claude in building discounted cash flow (DCF) valuations. Its first three steps gather data, study history and project sales.

Data sources are ranked. MCP servers come first, if configured, for structured financial data from providers like Daloopa. Historical financials supplied by the user come second. Web search or fetch comes third, for current prices, beta, debt and cash when needed.

A validation checklist follows. Claude verifies net debt versus net cash, a check the skill calls critical for valuation, and confirms diluted shares outstanding while looking for recent buybacks or issuances. It also validates that historical margins fit the business model, cross-checks revenue growth against industry benchmarks and verifies that the tax rate is reasonable, typically 21-28%.

Historical analysis spans 3-5 years and documents five areas: revenue growth trends (compound annual growth rate, or CAGR, and its drivers), margin progression (gross, EBIT and free cash flow margins), capital intensity (depreciation and amortization and capital expenditure as % of revenue), working capital efficiency (net working capital changes as % of revenue growth) and return metrics (trends in return on invested capital and return on equity). Summary tables report last-twelve-months (LTM) metrics.

Projection starts from the latest actual revenue, either LTM or the most recent fiscal year, and shows both dollar amounts and calculated growth:

```
Revenue(Year N) = Revenue(Year N-1) × (1 + Growth Rate)
Growth %(Year N) = Revenue(Year N) / Revenue(Year N-1) - 1
```